**Could Claude models have already seen the benchmark tasks used in Anthropic's cost comparisons? If so, surely it inflates every model equally and cancels out?**

They might have seen them, and you can't count on the effect cancelling. Many benchmarks in Anthropic's guide to optimizing for cost and intelligence on Claude Platform are public, so their tasks may have appeared in training data. That exposure can raise scores, and it can change costs too. The size of the shift can differ between models and between settings, so a gap between two configurations may be affected along with the absolute scores.

Anthropic describes one check for this kind of recall on SWE-bench Pro, a public software engineering benchmark, where a model judge found strong signs of recall on some of the problems.